`web_search` and `web_fetch` run on Anthropic's servers, yet in Claude Managed Agents they still obey the environment's `allowed_hosts` list when networking is `limited`. Each tool reacts to an unmatched host in its own way. `web_fetch` returns an error result to the agent, and `web_search` leaves results from that host out.

```json
{
  "networking": {
    "type": "limited",
    "allowed_hosts": ["docs.example.com"]
  }
}
```

Given this block, fetching a URL on `www.example.com` yields an error result, and searches return results only from `docs.example.com`.